**Did the slow test run die or not?**

Bogdan, a game developer, asks Claude Code to run a lengthy test suite. The command hits its time limit, and he is unsure whether it was killed, whether it printed anything useful, or whether he should launch it again.

Claude Code 2.1.311 (October 26, 2026) improved the result for shell commands that reach their timeout. The result now shows the output so far and says the command is still running in the background. On that version Bogdan can read which tests had already reported by the time the limit arrived. The message also tells him the original run has not ended, so starting a second copy would leave two runs going. To see whether he has the improvement, he runs `claude --version`.